Keeping the old key alive until its successor is in place lets a Claude API integration change credentials in a controlled order. The team settles on a personal or service account key, has that key created, and puts it into the integration. Only then does it disable the old key, check that requests succeed, and delete it. This choose, create, deploy, retire sequence is how Claude Platform replaces a legacy workspace key with an identity-tied Developer API key.